The Google Cloud's Agent Platform setup for Claude Code GitLab CI/CD (beta) lets GitLab CI jobs impersonate a service account via Workload Identity Federation (WIF) and authenticate without storing keys. The required steps are:

1. Enable the IAM Credentials API, the STS API and Google Cloud's Agent Platform API.
2. Create a Workload Identity Pool and provider for GitLab OIDC.
3. Create a dedicated service account with Agent Platform roles.
4. Grant the WIF principal permission to impersonate the service account.